**The cadence guard in oncall-kit's weather routine**

The cadence guard is the check that limits how often the weather routine, a status-reporting job, does its full work in the fictional `weather-week.md` example of Anthropic's anthropics/oncall-kit repository. Although the routine fires every 10 minutes, the guard aims for one full cycle every 60 minutes in quiet periods and every 20 minutes with an incident open. If the previous full cycle is more recent than that gap, the routine exits early, as this log line shows:

```
Tue 13:40  cadence guard: quiet, target 60m, last full cycle 30m ago · early-exit
```